After sitting in on two Model Context Protocol (MCP) community groups, an open-source program manager named Tomás noticed that each ran things differently, and nobody could say who was allowed to decide what. He began drafting his own checklist for how a group should describe itself.

That work already exists in SEP-2149, "MCP Group Governance and Charter Template", a Specification Enhancement Proposal created on 2025-01-15 that reached Final status. It establishes governance rules and a standardized charter template for MCP's two collaborative group types, Working Groups (WGs) and Interest Groups (IGs). It was written in answer to the same complaints Tomás had: community feedback about unclear delegation of authority and inconsistent processes across groups. He can start from its rules and template, remembering that a Final SEP is a historical record and that the current MCP specification and changelog are authoritative.